Legal summarization is a Claude Platform use case with its own in-depth production guide from Anthropic. The guide teaches how to have Claude summarize legal documents. Summarizing serves two purposes there: extracting the key information that the documents contain, and expediting research. It appears alongside guides on ticket routing, customer support agents, content moderation, and commerce agents.